Removing one cluster or host from a Claude Enterprise MCP tunnel takes extra work when that install's credential is also used elsewhere. In that case, the shared token has to be kept through the removal and then replaced on the install that stays. The best practice avoids this situation: instead of reusing one token across clusters or hosts, give every install of the tunnel stack its own connect token.